People whose work covers hiring, terminations, investigations, leave, policies, worker classification and international expansion are the intended users of one plugin in Anthropic's claude-for-legal repository: `employment-legal`. That list opens the plugin's setup, in the short preamble of the `cold-start-interview` skill. The same preamble asks "Not your area?" and directs anyone working in another field to run `/legal-builder-hub:related-skills-surfacer` instead.